**Why is auto_raise null for most of my members?**

*"In spend summaries I keep seeing auto_raise come back null. When would it ever have a value?"*

In a `BetaSpendSummary` from the Claude API's beta organization API, `auto_raise` reports the automatic raise belonging to the limit that `spend_limit_id` identifies. It is filled in only when two conditions hold together. First, `source` has to be the member's own per-user limit, meaning its type is `user`. Second, that per-user limit has to have an automatic raise.

If either condition fails, the field is `null`. A member whose effective limit comes from some other kind of source, such as a seat tier or RBAC group scope, will therefore show `null` here.